**Q: I'm pretty new to programming. When the code review skill in Anthropic's Engineering plugin checks whether my code is "correct", what kinds of mistakes is it looking for?**

Correctness is one of four review dimensions in the code-review skill, which ships in the Engineering plugin of anthropics/knowledge-work-plugins. It covers five kinds of problem. The first is edge cases, with empty input, null and overflow as the named examples. The second is race conditions and concurrency issues. The third is error handling and propagation, meaning how errors are dealt with and passed along. The last two are off-by-one errors and type safety. The skill's other three dimensions are security, performance and maintainability.